**Q: I'm writing my Zoom integration in a language that has no RTMS SDK. Is there any reference for talking to the protocol directly?**

There is. The Zoom plugin for Claude, kept in the `partner-built` folder of the anthropics/knowledge-work-plugins GitHub repository, has an RTMS skill with a manual WebSocket example at `partner-built/zoom-plugin/skills/rtms/examples/manual-websocket.md`. RTMS is the Zoom protocol that delivers audio, video, transcript, chat and screen share data over WebSocket connections, and the example implements the full protocol without the SDK. It names three intended uses: languages without SDK support, custom protocol requirements, and learning the underlying protocol. Your situation is the first of those. The code itself is JavaScript, so you would port its message flow to your own language.